**Cleaning up files when you run `/clear` in Claude Code**

Temporary files can be removed each time you run `/clear` in Claude Code, while an ordinary exit leaves them in place. A cleanup command for this might be:

```bash
rm -f /tmp/claude-scratch-*.txt
```

Running `/clear` ends the session with the reason `clear`, and one hook event filters on why a session ended. Add the command as a `"type": "command"` hook under `SessionEnd` and set `"matcher": "clear"`.